**`*anthropic.Error` in the Anthropic Go SDK**

`*anthropic.Error` is the one error type that the Go SDK for the Claude API defines. Go code doesn't catch a class per failure; it extracts this type with `errors.As()` and then compares its fields. Declare a variable named `apierr`, pass `err` for a failed call, or pass `stream.Err()` for an error event inside a stream. If `err` isn't `nil` and `errors.As()` finds no match, the cause is a connection failure, a client timeout, or a connection that dropped mid-stream.

```go
var apierr *anthropic.Error
if errors.As(err, &apierr) {
	// the API returned an error response
} else if err != nil {
	// connection failure, client timeout, or mid-stream drop
}
```